**Linked Billing Beta Terms and your support duty**

The Linked Billing Beta Terms are accepted at the moment you create your OAuth app. Offering Linked billing, the Claude Platform OAuth beta that charges Claude usage in your product to a customer's organization, also makes you the support contact for everything about the app, billed usage included. Anthropic's contribution is limited to two things in the customer's Claude Console: the approval page and the Linked platforms page. Tell customers how to reach you.